An engineering director learns that a non-developer on her staff has been building software with AI on the side, and she asks what might happen if those habits spread to her programmers. Mythical Games saw a version of this with project manager Kostiantyn Vlasenko after he built the stress management app Respiro with Claude Code.

Vlasenko began committing code releases and shipping features in his day job, and he shared his Claude folder and workflows with the engineering team. Most came back saying the workflow was much better than their own, he noted. As of Anthropic's May 1, 2026 profile, Mythical had a small internal team delivering work entirely through Claude. The transition was not frictionless: "It's hard for some engineers to switch the mindset of not completely controlling every line of code," he said.